**Q: Sandboxed command can't write to a folder under my home directory anymore. Linux. Fix?**

This matches a change in Claude Code 2.1.326 (November 16, 2026). On macOS, Linux and WSL, that release stopped sandboxed commands from writing to some sensitive home folders by default.

Some of those folders can be opened up again with the `sandbox.filesystem.allowWrite` setting, placed in user settings or in managed settings. Only some of them can be allowed this way, so the setting may not restore writes to the folder you have in mind. To confirm that the change applies to your installation, check the version with `claude --version`.